**Does plugin sync go both ways between claude.ai and Claude Code? I installed one from my terminal and it's not showing on the website.**

It only goes one way. Plugins you install from the Claude Code command line aren't added to your claude.ai account, which is why that one doesn't show up on the site.

The other direction does work. A plugin you add to your Claude account, for example from claude.ai/customize/plugins, downloads into Claude Code as a synced plugin the next time you start a session signed in to the same account. To load it, run this in that session:

```
/reload-plugins
```

Starting Claude Code again loads it as well.